**Availability of the Claude Code Managed Settings API**

The Claude Code Managed Settings API is in beta, and it is available only to Claude Enterprise organizations. The restriction covers `POST /v1/organizations/claude_code/managed_settings/rbac_group_default`, the endpoint that sets, replaces or clears the default Claude Code managed settings. The organization also has to be enabled for the beta: a request from one that is not enabled receives a `404` response.